A developer who wants Claude to do computer use or browser use on Amazon Bedrock (`bedrock-runtime`) should call the InvokeModel API with one of the select models that support these toolsets. Model support is identical for both, which means one compatibility check covers the pair. The toolset is then declared in the `tools` array: computer use takes an entry whose type is `computer_toolset_20260801`, and browser use takes an entry whose type is `browser_toolset_20260801`.